A small-shop owner who codes on weekends is packaging a local tool for Claude that needs an access key. Her first thought is to save the key in a text file next to the program.

The security reference of the `build-mcpb` skill, in Anthropic's `mcp-server-dev` plugin, says never to store secrets in plaintext files. For an MCPB bundle, a local MCP server packaged with its runtime, the route is to mark the setting `sensitive: true` in the manifest's `user_config`. The host then stores the value in the OS keychain and delivers it to the server via env var. Once the server has it, the value should not be logged or included in tool results.

If the host's keychain integration isn't enough, the reference says to use `keytar` in Node or `keyring` in Python directly.